A cookbook publisher sketches a pipeline in which one agent hands recipes to others: a unit converter, an allergen tagger and a copy editor. The sketch also has a box for a consulting agent that the lead can ask for advice. Everything must run on Claude Managed Agents on Amazon Bedrock (beta).

Only one multiagent type is offered there: `coordinator`. The `multiagent_20261001` type and advisors are not available, and neither are dynamic workflows. The consulting box can't be built as an advisor, so the design becomes a coordinator that lists the three specialist agents.

Permissions need planning as well. In a coordinator's session, subagents run as the session's IAM role and not as their own agent's role. Sample requests with the `coordinator` type are on AWS's page Add tools and skills.